Thinking, Claude's work on a problem ahead of its answer, is supported by twenty models:

- Opus: `claude-opus-5-6`, `claude-opus-5-5`, `claude-opus-5`, `claude-opus-4-8`, `claude-opus-4-7`, `claude-opus-4-6`, `claude-opus-4-5-20251101`
- Sonnet: `claude-sonnet-5-6`, `claude-sonnet-5-5`, `claude-sonnet-5`, `claude-sonnet-4-6`
- Haiku: `claude-haiku-5-5`, `claude-haiku-4-5-20251001`
- Fable: `claude-fable-5-2`, `claude-fable-5-1`, `claude-fable-5`
- Mythos: `claude-mythos-5-2`, `claude-mythos-5-1`, `claude-mythos-5`, `claude-mythos-preview`

These are the model IDs on the Claude API's list of supported models for the feature.